When curl requests the portal that hosts Kansas Medicaid manuals, the response is a 302 redirect to `obrar.cgi`, because the entire site is OAM-gated. The 50 fee-for-service manuals, one per service, are also reached only through a Kendo dropdown. A browser is therefore required to retrieve them from the KMAP portal, and that is how the `anthropics/healthcare` fraud-detection skill labels Kansas in its `STATES.md` scrape checklist: browser-only.